Kwame, an analyst who writes occasional scripts, has a local tool server ready and wants Claude for Desktop to know about it. He opens the app's configuration folder on his Mac, expecting a settings file, and finds none with the name he was told.

Claude for Desktop learns about Model Context Protocol (MCP) servers from a JSON file called `claude_desktop_config.json`. It is edited in an ordinary text editor, and if the file doesn't exist yet, the user creates it. A missing file is something Kwame fixes himself.

With VS Code installed, he opens the macOS path like this:

```bash
code ~/Library/Application\ Support/Claude/claude_desktop_config.json
```

He writes his server entry under the `mcpServers` key, saves the file under exactly that name in that folder, and restarts Claude for Desktop. Every MCP server he wants to use with the app goes into this same file.